**In which situations does `enabled_events` get an organization webhook request rejected?**

Two, and both return a `400`. `enabled_events` is the list of event types that an endpoint receives in the organization webhooks beta on the Claude API. A create request that lists no event types fails, with a message saying what's wrong. A list containing a type that organization webhook endpoints don't accept also fails, and that message lists the accepted types.

This Python SDK call supplies two valid types:

```python
client = anthropic.Anthropic()

endpoint = client.beta.organization.webhooks.create(
    url="https://example.com/anthropic-webhooks",
    name="Key alerts",
    enabled_events=[
        "external_key.failed",
        "external_key.recovered",
    ],
)
```

Updates treat an empty list differently: the endpoint keeps the event types that it already had.